A prompt function is the server-side function that defines a prompt (a set of user and assistant messages) on an MCP (Model Context Protocol) server, and it can accept parameters. In this Python example, a document formatting prompt expects a string parameter named `doc_id`, and the value that it receives gets interpolated into the prompt:

```python
def format_document(doc_id: str):
    # The doc_id gets interpolated into the prompt
```